**Adaptive thinking on Claude Sonnet 5.5**

Adaptive thinking is the form that extended thinking takes on Claude Sonnet 5.5, whose model ID is `claude-sonnet-5-5`. A Messages API request enables it through the `thinking` parameter with the type `"adaptive"`. A separate parameter, `output_config`, carries an `effort` value that controls how hard the model thinks. In the Anthropic Python SDK:

```python
import anthropic

client = anthropic.Anthropic()
response = client.messages.create(
    model="claude-sonnet-5-5",
    max_tokens=16000,
    thinking={"type": "adaptive"},
    output_config={"effort": "high"},
    messages=[{"role": "user", "content": "Should I move tonight's dinner indoors?"}],
)
```